An agency's technical director is about to sign off on a Mercado Pago integration that a junior colleague built for a yoga studio. The payments seem to go through, but she wants the work examined for weak spots in how it was built and how safe it is.

The Mercado Pago plugin, an integration toolkit for Claude Code listed in the Claude marketplace, assigns that job to its `mp-review` skill. This skill performs quality checks and security checks, the two kinds of examination the director is after.

Within the plugin, one agent routes to four skills. Three of them deal with building and preparing an integration: `mp-integrate`, `mp-webhooks` and `mp-test-setup`. The fourth, `mp-review`, is the one that does the checking.